**Registering a `private_key_jwt` client: ID, grant type, assertion**

A `private_key_jwt` client is registered only if the authorization server requires a client for workload authorization grants, the JWTs signed by a self-hosted Claude Managed Agents deployment. It is registered under the deployment's key set, and its ID must be something other than the deployment's issuer URL. The JWT bearer grant type is the only one allowed for it. In the client's assertion, `aud` is the authorization server's issuer URL and `exp` is 150 seconds after `iat`. The server accepts each `jti` once.